A beekeeping logbook converts voice notes from hive inspections into JSON with Claude Sonnet 5.6. One week the honey count and the brood count trade places. The Python code grabs the first piece of the reply, lists its values and assigns them in order.

Structured outputs on the Claude API (`output_config.format`, which holds the reply to a JSON schema) call for three habits. Check `stop_reason` before parsing anything. When it is `end_turn`, take the JSON from the last `text` block of `content`. Then look up each value by key, because the order of values can vary.

```python
if response.stop_reason == "end_turn":
    texts = [b for b in response.content if b.type == "text"]
    record = json.loads(texts[-1].text)
    brood = record["brood_frames"]
    honey = record["honey_frames"]
```

A response with any other stop reason skips this parsing branch.